`Google Cloud credentials expired or invalid` is the Claude Code error for Google Cloud's Agent Platform rejecting your Google Cloud credentials or finding them expired. The request came back with a 401, the status Agent Platform uses to report credential expiry. The message reads like this, with a hint that varies by setup:

```text
Google Cloud credentials expired or invalid · refresh your Google Cloud credentials (application default sign-in, or the key file in GOOGLE_APPLICATION_CREDENTIALS) and retry · API Error: 401 ...
```

Before v2.1.273, this 401 showed a generic message instead.